The value `disabled` for the `thinking` type is accepted on a Claude API retry that redeems a fallback credit token (a beta token returned with a refusal), provided the refused request omitted `thinking`:

```json
{"thinking": {"type": "disabled"}}
```

The allowance can't be combined with another one. A token from a `server-side-fallback-2026-07-01` request lets the retry leave out a field whose value the fallback model rejects, and a retry that uses that option may not also send this value.